`text_editor_20250728` is a version of the text editor tool for the Claude API, released on July 28, 2025. It fixes some issues from previous versions of the tool. It also adds `max_characters`, an optional parameter that lets you control the truncation length when large files are viewed.